A developer's recipe app makes two kinds of Messages API calls. Ingredient tagging switches reasoning off, and weekly meal planning sets a fixed token allowance for reasoning. After the model name changes to `claude-fable-5-2`, both calls come back with a 400 error.

These are the two settings at fault:

```text
thinking: {type: "disabled"}
thinking: {type: "enabled", budget_tokens: N}
```

The first disables thinking, and the second is manual extended thinking. Claude Fable 5.2 and Claude Mythos 5.2 reject both, because adaptive thinking is always on for these models. Under adaptive thinking, the model itself determines when to think and how much. Claude Fable 5.1 worked the same way.

The fix is to remove both settings from the requests. To influence how deeply Claude Fable 5.2 thinks on tagging versus planning, the developer uses the effort parameter.